Before booking time for her staff to watch a vendor session, a school district's technology trainer, Lena, asks who presents it and whether it shows the product working or only talks about it.

Anthropic's Claude for Work webinar on Research and the Google Workspace integration has both parts. Scott White, Head of Product, Enterprise at Anthropic, shares the vision behind the two features. Anthropic's Applied AI team then follows with live demonstrations, in which Claude analyzes emails, calendar events and documents alongside web searches. Hannah Moran, of Applied AI at Anthropic, is the other featured speaker. Research is the capability that conducts multiple searches across connected internal data and the web, and the Google Workspace integration connects Claude to Google mail, calendar and documents. Lena's staff would hear the reasoning first and then see the features used.